A dermatology data scientist has a trained spatial model of a skin biopsy and two requests on her desk. One colleague wants a single name per location for a colored map, and another wants probabilities for the cell types.

One method serves both. In the scvi-tools skill of Anthropic's bio-research plugin, a trained resolVI model (the semi-supervised spatial method in `scvi.external`) gives refined cell type predictions through `model.predict`. The `soft` argument sets the output: `soft=True` returns probabilities and `soft=False` returns labels. Both example calls use `num_samples=3`. The skill saves the labels in `adata.obs["resolvi_celltype"]` and plots that column with squidpy:

```python
cell_type_probs = model.predict(adata, num_samples=3, soft=True)
cell_type_labels = model.predict(adata, num_samples=3, soft=False)

adata.obs["resolvi_celltype"] = cell_type_labels

sq.pl.spatial_scatter(adata, color="resolvi_celltype")
```

She sends the plot to the first colleague and `cell_type_probs` to the second.